How many times should a tester run a new security information and event management (SIEM) job after a colleague records an attestation? There is no fixed count: keep going until the new event has been saved. An attestation is a person's recorded statement about a security control, and making one adds an activity to the Compliance API Activity Feed. An empty `data` array before anyone attests is valid, so the test has to wait for that human step. The record to look for in storage is the Security posture activity whose `type` is `org_security_control_attestation_updated`.